A climbing gym chain is freeing up a server that relays Claude's class booking lookups. The owner's nephew plans to kill the visible containers and call it finished, unaware of a nightly scheduled job and an older project started from the same folder.

Stopping a departing Docker Compose install of a Claude Enterprise MCP tunnel takes three actions. In its deployment directory, stop the tunnel client and remove the containers:

```bash
docker compose stop tunnel-client && docker compose down
```

Next, remove any daily renewal of this install from the host's schedule.

Finally, run `docker compose ls -a`. For each other project that it lists from this directory, repeat the command with the project's name after both uses of `docker compose`:

```bash
docker compose -p <name> stop tunnel-client && docker compose -p <name> down
```